**Q: On a `claude_skill_replaced` record from the Compliance API, is `skill_version` the old version or the new one? And for plugins I should look for `claude_plugin_replaced`, right?**

It is the new one. In the Compliance API feed (`GET /v1/compliance/activities`), `claude_skill_replaced` records that a skill was replaced, and its `skill_version` gives the version of the skill after the replacement. The field is an optional, nullable string, and the activity has no separate field for the previous version.

Your guess about plugins is off. When a skill that works as a plugin is replaced, the activity recorded in place of `claude_skill_replaced` is `claude_plugin_version_created`. Filter on both of those types if you want to see replacements for all of your skills.